Three requests in Claude Managed Agents (beta) can fail from one organization-level cause. A new session is refused because its agent has Model Context Protocol (MCP) servers. A session update that adds an MCP server does not go through. Validation of an MCP OAuth credential in a vault fails as well. All three follow when an organization admin has turned off the MCP connector in the Claude Console, a setting that Amazon Bedrock does not offer.